The config file for a newsroom fact-checking tool pins a different Claude model for each task. Before letting publishers hold their safety data, the maintainer wants to confirm that every pinned ID will work.

Offering Enterprise Frontier Safeguards (EFS) to customers, in beta and subject to Anthropic's approval, puts safety data in a bucket that the vendor or customer holds. It supports these models:

- Haiku: `claude-haiku-5-5`, `claude-haiku-4-5-20251001`
- Sonnet: `claude-sonnet-5-6`, `claude-sonnet-5-5`, `claude-sonnet-5`, `claude-sonnet-4-6`
- Opus: `claude-opus-5-6`, `claude-opus-5-5`, `claude-opus-5`, `claude-opus-4-8`, `claude-opus-4-7`, `claude-opus-4-6`, `claude-opus-4-5-20251101`
- Fable: `claude-fable-5-2`, `claude-fable-5-1`, `claude-fable-5`

The maintainer compares each pinned ID with these sixteen and replaces any ID that isn't among them before sending that task's traffic to a workspace with EFS on.